When a vendor's bill arrives at a price different from the one on the order, the `ap-processor` skill would flag the difference as a variance. One line in the ordering email can head that off: a question checking whether the price still holds. Adding it is worthwhile whenever the last known price is stale, according to the inventory-planner skill, which guides Claude's vendor emails in Anthropic's Small Business plugin.